**Example users of the Kahoot! plugin**

The Kahoot! plugin's listing in the Claude marketplace names three example users, each paired with a task. The first is a teacher designing formative assessments. The second is a manager running zero-prep icebreakers, and the third is a student creating personalized flashcards. The listing offers them as people for whom AI can generate a ready-to-play multiple-choice activity tailored to their needs.